**The four `type` values of `sensitivity_labels` (Inference hooks)**

`found`, `unreadable`, `not_applicable`, and `not_checked` are the possible values of `file.sensitivity_labels.type`. That object reports Microsoft Purview sensitivity labels (MIP labels) in a file frame, the request that Inference hooks sends to an organization's AI security server for a covered upload. Inference hooks are limited to Claude Enterprise, and file checks are in beta. `found` comes with `labels`, holding 0 to 16 entries in no set order; an empty list means Anthropic found none. Only `unreadable` and `not_checked` carry a `reason`.

```json
{ "type": "found", "labels": [] }
```